To remove a Claude Managed Agents session that you no longer want, use the same URL that returns the session's details and change the HTTP method. A GET on `https://api.anthropic.com/v1/sessions/$SESSION_ID` reads the session, while a DELETE on it deletes the session. Because Managed Agents is in beta, the header set includes `anthropic-beta: managed-agents-2026-04-01`.

```bash
HEADERS=(
  -H "Content-Type: application/json"
  -H "x-api-key: $ANTHROPIC_API_KEY"
  -H "anthropic-version: 2026-10-21"
  -H "anthropic-beta: managed-agents-2026-04-01"
)

curl -X DELETE https://api.anthropic.com/v1/sessions/$SESSION_ID \
  "${HEADERS[@]}"
```